**Hi! I approve every `bash` command my Claude Managed Agents agent wants to run. If I take a few minutes to review one in an async tools session, will the shell be just as it was when the agent asked?**

Don't count on it. With async tools enabled (Managed Agents is in beta), a call that waits on you doesn't stop the agent's other work. A `bash` call whose `evaluated_permission` is `ask` sits until you send a `user.tool_confirmation` event, but the approval holds that one call only. The shell's state can change during the wait, so review the command knowing that it may run against a different state than the one that existed when the call was made.